**Q: While debugging our Managed Agents orchestrator I dump each work item to stdout, which goes to our log collector. Anything in there I should strip?**

Strip `secret`. On a self-hosted work item, `work.secret` is a live credential scoped to one session, and it must never be logged.

Its proper destination is the container that serves that session, where it becomes the `ANTHROPIC_WORK_SECRET` environment variable. The worker in the container authenticates with it, and uses the same value for any memory stores attached to the session. No other sandbox should receive it.

In Python, log the identifiers and leave the credential out:

```python
print("dispatching", work.id, work.data.id)  # work ID and session ID only
container_env = {"ANTHROPIC_WORK_SECRET": work.secret}  # this session's sandbox only
```